A user of the MakeBox for Pinterest plugin for Claude may need to link a Pinterest account, unlink one, or check the MakeBox for Pinterest account itself. The same user may want plans, the monthly Pin allowance or an error explained. One component of the plugin covers both the account actions and those explanations, and its name is `connect-pinterest`.